`ANTHROPIC_API_KEY` holds the API key used to authenticate to the Claude API. Set it in a shell like this:

```bash
export ANTHROPIC_API_KEY="sk-ant-..."
```

The `export` command sets the value for the current shell session only. Both the Anthropic SDK and the `ant` CLI, Anthropic's command-line tool, read the variable automatically.